**How do I report an edit that can't be made append-only?**

*We do keep-tail compaction without the `compact-2026-09-04` beta. There's nothing to rewrite. Leave it out?*

Include it under "measured and decided". Preserved thinking on the Claude API, on models such as Claude Fable 5.1, keeps earlier `thinking` blocks valid when already-sent content stays unchanged. Some edit shapes, including yours, have no natural append-only form, so the outcome is a decision in place of a code change.

Record three things: what was measured, the cost of keeping the edit, and the setting chosen. The choices are `"error"`, which fails the request on a mismatch, and `"drop_block"`, which loses the affected reasoning and keeps serving. Never use `"error"` in production while a measured but unfixed cause remains.